`entry` and `minHostVersion` are not fields of the MCPB v0.4 manifest, the file that describes a local stdio MCP server bundled with its runtime. In place of `entry`, the manifest uses `entry_point` inside the `server` block. In place of `minHostVersion`, it uses `compatibility.claude_desktop`, a semver range that blocks the install on an older host.

```json
"compatibility": {
  "claude_desktop": ">=1.0.0"
}
```